Every spring, a landscaping firm has Claude rewrite the watering schedules for hundreds of irrigation zones. The developer's safety net is home-made: duplicate all the schedule files, let Claude edit, then have an employee skim the differences.

A verifiable intermediate output replaces that routine. In an Agent Skill, a directory of `SKILL.md` instructions and scripts, Claude first writes a structured plan file, and a script validates it before execution. This brings four benefits:

1. **Early detection.** Validation finds problems before any change is applied.
2. **Machine verification.** The script's check is objective, unlike a quick skim.
3. **Reversible planning.** Claude can rework the plan repeatedly without touching the original files.
4. **Clear debugging.** Error messages point to specific problems.

The approach is called "plan-validate-execute," and a batch operation such as this schedule rewrite is one of the cases it is intended for.